Before anyone approves test spending, the lead on a solar-panel sizing assistant (Claude Haiku 5.5) must show that saved customer chats really do lose earlier reasoning, and at which turn. The Claude API's token-counting endpoint supplies that evidence at no charge. `/v1/messages/count_tokens` applies the preserved-thinking check, which compares each replayed `thinking` block with the conversation it came from, and it samples no output. In `error` mode a 400 marks a break:

```text
python3 shared/preserved-thinking-migration/drop_block_probe.py captures/ --yes --count-tokens --mode error
```

This pass is the cheapest way to find the first break, and it belongs ahead of any paid replay. It tells her whether something is broken and where. It cannot tell her how many blocks were lost, because the endpoint returns no `input_transformations`, the per-block list of drops. Getting that count takes a billed `/v1/messages` replay.